A sales enablement manager at a software firm keeps seeing reps use the same weak lines in outreach. Telling them to stop hasn't helped, because they don't know what to say instead.

The brand guidelines output template in Tribe AI's Brand Voice plugin for Claude Cowork has a place for this. The template belongs to the guideline-generation skill in Anthropic's knowledge-work-plugins repository. Its "Language to Avoid" section lists anti-patterns, meaning phrases or patterns that work against the brand. Each numbered entry has three parts:

```markdown
### Anti-Patterns
1. **"[Phrase/pattern]"** — Problem: [what happens], Better: "[alternative]"
```

The entry quotes the wording, explains the problem it causes and supplies a better alternative, so a rep gets both the reason and the replacement. The template says to omit this section if transcript data is unavailable.